**What the live Postgres tests leave in the database**

A database used to test the Claude Agent SDK for Python's example Postgres session store ends up clean afterwards. Every run works in a newly created, random-suffixed table, and teardown removes that table with `DROP`. This behavior applies to the live-only module `tests/test_example_postgres_session_store.py`, which targets the real server named in the `SESSION_STORE_POSTGRES_URL` environment variable and is skipped when that variable is absent.